**Role assignment for image prompts**

Role assignment is a traditional prompt engineering technique in which the prompt tells Claude who it is or what it is skilled at. According to the Claude Cookbook notebook "Best practices for using vision with Claude" (May 8, 2024), whose code uses `claude-opus-5-5`, techniques like this can fix hallucination issues on images. Its counting example opens the text block with a role: "You have perfect vision and pay great attention to detail which makes you an expert at counting objects in images."